An orchard manager's harvest planner works over several days. On Monday, Claude builds a yield table with the Claude API code execution tool. On Wednesday, the manager wants a column added. The app currently downloads the table and uploads it again with each new request.

Container reuse removes that shuffle. The code execution tool runs in an isolated container, and containers persist for 30 days and can be reused across requests. The app extracts `container.id` from Monday's response, stores it, and passes it to subsequent requests, which then work in the same container.

The state maintained this way is files, so Monday's table is still there on Wednesday. Python variables are also maintained when programmatic tool calling is used, the feature in which Claude composes tool calls into a script that runs in the container.